**Can a leaked audit feed key alter a Claude for Government organization?**

Suppose the key that a SIEM collector uses to pull audit events from Claude for Government ends up in the wrong hands. Whoever holds it cannot use it to make changes in the organization, because the interface it unlocks permits reading only. That interface is the Compliance API, which all Claude for Government organizations have by default.